**So once Claude for Manufacturing is installed, it can run the machines on our line too?**

No. Claude for Manufacturing doesn't operate equipment. Its skills handle work such as drafting quotes, ranking the likely causes of a breakdown and compiling production reports.

For operating equipment, Anthropic said on November 12, 2026 that it was developing something separate, called the Model Hardware Standard. It described the Model Hardware Standard as a research preview that gives programmable equipment a standard way to describe three things: its measurements, its settings and its safety limits.